A sandboxed command that can write to the sandbox tool's own files can alter them, and the altered code then executes unsandboxed the next time the tool starts from that location. For Anthropic Sandbox Runtime (srt), this happens when the package sits in `<project>/node_modules/` and the project is writable. Keeping srt clear of all allowed write paths avoids it, either through a global prefix outside them or by running `npx` from outside the project. The risk does not extend to a copy that has been compiled into an application.